Detection rules at a food-delivery company are all written against one shared event format, the Open Cybersecurity Schema Framework (OCSF). A developer adding Claude organization events to that pipeline has opened a spreadsheet and started guessing where each incoming field belongs.

The events are Security posture activities from Anthropic's Compliance API Activity Feed, type `org_security_control_attestation_updated`. Each one reports a change to an attestation, a person's recorded statement about a recommended setting or practice, through fields such as `control`, `action`, `status`, `actor` and `created_at`. They can be mapped to OCSF, and Anthropic documents the mapping in "Map Security posture events to OCSF", so the guesswork can stop.

Collection works as usual: request `GET /v1/compliance/activities` with a Compliance Access Key that covers the organization and has the `read:compliance_activities` or `read:org_audit` scope, re-read 4 hours per run and 15 days daily, and deduplicate on `id`.